**Exposures that call for the full compromise response**

The response to a compromise, which shuts down and replaces a Claude Enterprise MCP tunnel, covers two kinds of credential exposure. The first is tokens: a connect token and a setup token could both have been exposed. The second is key material: the private key of the certificate authority (CA) or of the server certificate could have been exposed, or the `mcp-tunnel` Secret or `data/` directory, either of which can hold that key. A possible exposure is enough, and it doesn't have to be confirmed.